Store managers type questions such as "why did returns rise in March?" into an analytics dashboard, and a gray line under the box used to narrate Claude's progress while it reasoned. On Claude Sonnet 5.6, the line stays empty and then fills in after the reasoning is over.

That line is fed by thinking summaries, the summarized account of Claude's reasoning. Claude Sonnet 5.6 delivers each summary only after the reasoning ends, so a streamed summary no longer works as a live indicator.

An application that streams summaries has two options. It can show progress another way, such as its own "analyzing your data" indicator during the wait. It can also replace the summaries with thinking titles, which are in beta. The developer should check the client too: with LiteLLM, or any client that waits for text, the application needs to avoid timeouts while Claude Sonnet 5.6 thinks.